# Troubleshooting: Claude Code doesn't connect a project MCP server that settings approve

**Symptom.** A repository defines MCP (Model Context Protocol) servers in `.mcp.json` and commits this to the shared project file, `.claude/settings.json`:

```json
{
  "enabledMcpjsonServers": ["memory", "github"]
}
```

The key lists servers that Claude Code should connect without asking, but a teammate finds that the approval has no effect.

**Cause 1: the folder isn't trusted yet.** Before the folder's trust dialog is accepted, Claude Code disregards `enabledMcpjsonServers` and `enableAllProjectMcpServers` in the shared project file. It still honors them from user settings (`~/.claude/settings.json`), managed settings and the `--settings` flag. The commands `claude mcp list` and `claude mcp get` follow the same rule as the session. Accept the trust dialog, or put the approval in one of the honored places.

**Cause 2: the names don't match.** Each string must be the server name as it appears in `.mcp.json`.

**Cause 3: an earlier rejection.** If the server's status shows as rejected, open `.claude/settings.local.json`. Rejecting a server in the approval dialog puts `disabledMcpjsonServers` in that file, just as approving one puts `enabledMcpjsonServers` there. A listed rejection outranks any approval.

**Cause 4: a competing `false`.** This one applies when the project relies on the blanket switch `enableAllProjectMcpServers` to approve every server. In a trusted folder, a `false` in a higher-precedence settings file cancels a `true` in a lower one. An untrusted folder behaves differently: one `true` in any honored file approves all project servers that aren't rejected, whatever the other files say for that key.